The `browserState(ctx)` option of a browser toolset driver (`browser_toolset_20260801`, in the Anthropic TypeScript SDK's beta helpers) returns every open tab and drains the driver's state changes. Those changes are tabs that opened and downloads, described by the generated `BetaBrowserStateChange` types. They also include a `{ type: 'dialog_dismissed', kind, message }` entry for each native dialog that the driver dismissed, because none of the toolset's member tools answers a dialog.

```ts
const tabs = () =>
  backend.tabs().map((t) => ({ tab_id: t.id, title: t.title, url: t.url, active: t.active }));
super({ ...options, browserState: () => ({ tabs: tabs(), state_changes: backend.drainChanges() }) });
```

`backend` stands for whatever reaches your browser.